**`/rest/api/3/issue/{keyOrId}/watchers`**

`/rest/api/3/issue/{keyOrId}/watchers` manages the watchers of a Jira Cloud issue and supports GET, POST and DELETE. The `jira-api` skill in Anthropic's anthropics/claude-tag-plugins repository notes that POST and DELETE identify the user differently:

```
POST   /rest/api/3/issue/{keyOrId}/watchers                 # body: "accountId"
DELETE /rest/api/3/issue/{keyOrId}/watchers?accountId=...   # no body
```

The POST body is a bare JSON string holding the user's `accountId`, while DELETE takes that identifier as a query parameter.